A crossword publisher's developer has written careful instructions for checking clues against house style. Asked to summarize them in a line, he writes "Clue style checker" and moves on. That line names a function but says nothing about the moments that call for it.

His instructions are packaged as an Agent Skill on Claude Platform, and the summary is the `description` field in the YAML frontmatter of `SKILL.md`. A description should cover two things: what the Skill does and when to use it. Claude uses this field to choose the right Skill among those available, so both halves matter.

```yaml
description: Checks crossword clues against house style and flags mismatched tense or plurals. Use when an editor submits clues or asks for a clue review.
```

The first sentence gives the what and the second gives the when. The field must be non-empty, free of XML tags and at most 1,024 characters.